A climbing gym's developer has three small TypeScript functions for a Claude agent: list routes, check class capacity, look up opening hours. None needs approval, and she would rather not write event-handling code around them.

In Claude Managed Agents these are custom tools, which her application executes, and the SDK's session tool runner can run the calls for her. It is available in Python, TypeScript and Go. The runner skips denied and closed calls, serves subagents, reconnects, and retries its sends.

She gives it every custom tool that this client answers. On a cloud environment she never gives it the agent toolset, since the sandbox's commands would also run on her machine. A call gets 325 seconds, and a tool that was running when the process died runs again, so tools must be safe to repeat. Her own event loop would still allow or deny any `ask`.